An unusual or large amount in a journal entry needs an explanation and a justification before a reviewer approves it. The reviewer also confirms that no existing entry already records the same thing, that the preparer has authority for an entry of that size, and that the auto-reversal setting is appropriate, given that accruals should reverse. Anthropic's finance plugin lists these checks in the review checklist of its `journal-entry-prep` skill.